**Models and effort in Claude Code 2.1.280**

Claude Code 2.1.280, released on September 22, 2026, changed which model many sessions start on and which effort level that model uses.

The release added Claude Opus 5.5, whose model ID is `claude-opus-5-5`, and made it the default Opus model. It came with a 1M context window and a price of $4/$20 per Mtok (million tokens). Cache reads were priced at $0.20/Mtok, a figure that belongs to Opus 5.5 alone.

The plan defaults moved in the same version. Pro and Team Standard switched their default model from Sonnet to Opus, which brought them in line with Max, Team Premium and Enterprise.

Two rules changed for the effort level, the setting that `/effort` picks. First, a level saved before `/effort` became per-model stopped applying to newly released models such as Opus 5.5. Those models start at their own default until you pick a level. Second, Opus 4.7, Opus 4.8 and Fable 5 stopped holding their launch-default effort over a choice made elsewhere, namely:

- `/effort` in `-p` or the Agent SDK
- an `effortLevel` from project settings, managed settings or `--settings`
- a per-model level

Users of the Claude Code extension for VS Code gained a way to see which model a session uses. The release added a Status dialog, opened by typing `/status`, that shows the session's version, account, model and server details. It arrived with two other dialogs: Sandbox (`/sandbox` or the panel menu) and Claude in Chrome (`/chrome` or the panel menu).

The installed version of Claude Code can be checked with this command:

```bash
claude --version
```